To work out which API version a Python application uses when it calls Claude, look at the major release of the `anthropic` package it runs. Each Claude API request uses an API version, and requests sent through the Anthropic Python SDK use the one that was current at the time the installed major release came out. The deciding value is therefore the SDK's major version.